Restricted by place but never by time: that describes a key for the Admin API in a Claude Enterprise organization that uses the beta IP allowlist. Requests to the Admin API and the Compliance API are checked against the organization's IP ranges, provided the key covers just that organization. The check decides where the key is accepted and has no effect on how long it lasts. The key type in question, the Enterprise Admin API key, has no expiration.